The QuickDesign skill's narrative-arc reference illustrates three kinds of arc with an example editorial perfume promo. In the gaze arc, the subject looks off-camera, slowly turns to lock eyes with the lens, then holds the gaze with a slight smile. In the prop-interaction arc, a crystal is held still between the teeth, then bitten, cracked and chewed, and the mouth ends empty with a slow swallow and faint smile. In the product arc, there is no bottle, then the bottle enters the frame from below near the lips, and finally it is held at the chest with its label readable.